**Preserved thinking and edits to earlier prompt content**

On Claude models with preserved thinking, editing previously sent content carries a risk beyond losing the prompt cache. Thinking blocks are the blocks of reasoning that Claude returns and that an application can pass back in later requests. If the tools, the system prompt or an earlier message has been edited, a Claude API request that sends those blocks back can get a 400 error. Appending a mid-conversation system message (`{"role": "system"}`) on a supported model changes instructions or tools while leaving that content as first sent.